`max_tokens` is both a request parameter and a stop reason in the Claude Messages API. As a `stop_reason` value, it reports that the output hit the limit that the request set and was cut off. Two remedies exist: set a higher `max_tokens`, or continue the response. If the truncated output ends in an incomplete `tool_use` block, retry with a higher limit to get the whole call. Requests that enable Resumable Messages (beta) follow that feature's procedure for this stop reason instead.